# Briefing: Taking S&P Global Plugin Skills Outside Claude

**Summary.** The S&P Global Plugin follows the Claude Cowork standard, yet its README states that all skills and the underlying data layer are platform-agnostic, meaning they are not tied to a single AI platform. The README invites anyone who wants to use the skills in another environment to do so.

**Why the skills are portable.** They are built on open standards (MCP) and designed to work across AI platforms and agent frameworks. Each skill is a plain markdown file that needs no special formatting or tooling.

**What a platform must support.** Custom instructions, system prompts or knowledge file uploads are each sufficient. The mechanism varies by platform, but the aim is constant: the model should hold the skill content as persistent context. A system prompt or persistent instruction layer takes pasted markdown, while file-based knowledge retrieval takes an uploaded skill file.

**ChatGPT.** The README lists three placements:

- pasting the content into Custom Instructions, reached through Settings → Customize ChatGPT;
- uploading it as a knowledge file within a Project;
- adding it to a Custom GPT's configuration.

The first two differ in reach. Custom instructions apply globally across sessions, and Project-level files scope the context to a specific workflow.

**Microsoft Copilot.** The skill content goes into a custom prompt or a system instruction, and which one depends on the Copilot configuration, such as M365 Copilot or Copilot Studio. Enterprise deployments via Copilot Studio allow knowledge sources to be uploaded directly.